First drafts of agreements and memos that follow a firm's own conventions are what one Claude-powered legal work platform says its users can produce. The wording on the Claude Marketplace is: "Generate first drafts of agreements and memos that reflect your firm's own conventions." The platform making that claim is Legora, and its listing names the capability "Drafting."